For a Claude Code plugin skill to load when it is needed and give targeted guidance, three qualities deserve the author's attention: a strong trigger description, progressive disclosure (a lean SKILL.md with detailed material held in separate files), and instructions in imperative style, such as "Validate the input before processing." That list of priorities closes the implementation workflow of skill-development, a skill in the plugin-dev plugin in the anthropics/claude-plugins-official repository.